Six months into her translation business, a founder has seven paying clients and asks what the data says about her perfect customer.

With so few, the data says nothing reliable, and the lead-finder skill in Anthropic's Small Business plugin tells Claude to be open about that. The skill normally derives an Ideal Customer Profile, a description of a business's best customers, by comparing the top and bottom 25% of those who already pay. With fewer than about ten customers, its guide says the honest answer is that there is no statistical pattern yet. Claude is told to say so and to build the profile from the owner's judgment instead. The guide adds a warning: "Do not dress up a hunch as analysis." The founder still gets a profile, but it is presented as resting on her own judgment.